A contracts paralegal at a fitness chain keeps seeing subscriptions roll over because the cancellation window closed months early. Her team has no written standards, and she hopes setup will capture this.

The cold-start interview in the commercial-legal plugin, part of Anthropic's claude-for-legal repository, does so when the team has no playbook (a document of standard positions) to share. Under term and termination, it asks how much notice the team needs for termination for convenience, the longest auto-renewal notice-to-cancel it will accept, and whether termination fees are ever acceptable. Governing law gets three short questions: "Preferred? Acceptable? Never?"

The list closes with "The one thing": "If a contract has exactly one problem that would make you refuse to sign it, what is it?" Answers are written to the sales-side or purchasing-side playbook subsection being built.